**`response.content` as the assistant message after a pause**

`response.content` holds the blocks of a paused turn, and the Anthropic Python SDK accepts it directly as the content of an `assistant` message. This example completes a web search on `claude-opus-5-6`, with no container ID and without Resumable Messages (beta):

```python
if response.stop_reason == "pause_turn":
    continuation = client.messages.create(
        model="claude-opus-5-6",
        max_tokens=4096,
        messages=[
            {"role": "user", "content": "Search for latest AI news"},
            {"role": "assistant", "content": response.content},
        ],
        tools=[{"type": "web_search_20250305", "name": "web_search"}],
    )
```

The web search tool is defined again exactly as in the first request.